**Q: I spent ages setting up my writing style and preferences in Claude. Does going incognito reset it to a blank slate?**

Your setup carries over. Inside an incognito chat, a temporary conversation that isn't saved to your chat history, Claude can access your profile information, such as custom styles and personal preferences. What it sets aside is memory: if you use Claude's memory, an incognito chat doesn't draw on existing memory and isn't included in future memory entries. A custom style for short, informal replies, for example, is still accessible to Claude in incognito mode, while details held only in its memory are not used.